**Why M3 date parsing needs two patterns**

One date pattern is not enough to read a shipment from Infor M3, because a shipment record holds a date written without hyphens and another written with them. Other M3 records can mix the forms too. For this reason the ERP connector file in Claude for Manufacturing has the plugin's skills accept the compact style, like `20261015`, and the hyphenated style, like `2026-10-15`. It also notes that 16:00 arrives as `1600`. The two date formats are `YYYYMMDD` and `YYYY-MM-DD`.